**"Session failed to start: the session container never connected — please try again." What now?**

That Claude Tag message in Slack means the session for your request never started at all. It differs from the "Still waiting for available capacity" notice, where a session exists and is only queued. A failed start won't resolve by waiting, but the underlying failure is usually temporary.

To retry, mention `@Claude` in the same Slack thread where the message appeared. If the session fails to start a second time, ask an admin, which for Claude Tag means whoever manages your organization's Claude account at claude.ai.